**Which system prompt goes on the last meta-summarization request?**

*I copied my real-estate-analyst system prompt into the merge call. Is that what Anthropic's Python example does?*

No. The final request of meta-summarization, the one that merges per-chunk summaries into a single summary, has its own system prompt:

```python
import anthropic

client = anthropic.Anthropic()
model = "claude-opus-5-6"
max_tokens = 16000

response = client.messages.create(
    model=model,
    max_tokens=max_tokens,
    system="You are a legal expert that summarizes notes on one document.",
    messages=[
        {"role": "user", "content": final_summary_prompt},
    ],
)

summary = next(block.text for block in response.content if block.type == "text")
```

The variable `final_summary_prompt` holds the merge instructions plus the chunk summaries, and it travels as one user message. The `model` and `max_tokens` values shown are the example's defaults, Claude Opus 5.6 and 16000. The last line walks `response.content` and takes the text of the first block whose type is `"text"`, which the example returns as the finished summary.